**Why a non-interactive Claude Code command can fail with a flag conflict**

An error that names a conflict between options means that a CLI option was paired with `-p` (Claude Code's non-interactive flag) that cannot combine with it. Two cases produce this: adding `--bg`, and adding `--cloud` with a task description. There is one permitted cloud combination. To queue a message into a cloud session and have the command exit, pass that session's ID to `--cloud` along with `-p`.